Select is the Library option used to delete several chats at once in the new look in Claude. Go to Library > Type > Chats, click the filter icon, and choose Select. Library is the sidebar item that holds chats and artifacts organized by day. The new look is a beta layout for Claude on the web and Claude Desktop, rolling out gradually on Free, Pro, Max and Ultra plans.